**Q: First-grade teacher here. How is a science lesson from Claude's lesson plan skill laid out, and how long does each part run?**

First grade falls in the K–2 band, which the science reference of Anthropic's `k12-lesson-plan-creation` skill titles "Concrete Phenomena, Teacher-Facilitated Sensemaking". The structure has five phases, in this order:

1. Launch Phenomenon: 5–10 min
2. Investigation: 15–20 min
3. Sensemaking Discussion: 10 min
4. Model/Representation: 5–10 min
5. Exit Ticket: 3–5 min

The hands-on Investigation gets the largest block of time. Grade band is the skill's primary structural branch for science, so Claude is told to determine it and apply the matching structure before drafting.